**Our template appends "Also check..." for each extra item. Harmless, right?**

We build Claude API user messages by tacking on follow-ups, and we'd like the tool calls to come back in one response.

**Answer:** It's worth changing. To encourage parallel tool calls, where Claude requests several tools in one response, fold the items into one combined request instead of adding them as afterthoughts:

```text
Instead of:
"What's the weather in Paris? Also check London."

Use:
"Check the weather in Paris and London simultaneously."
```

Your template can also state the intent outright:

```text
"Please use parallel tool calls to get the weather for Paris, London, and Tokyo at the same time."
```

Targeted prompting like this makes parallel calls more likely on all Claude models.